**We removed a user from our Claude organization, yet a service account key he made still authenticates. Is that a bug? What would actually make it stop?**

That's the intended behavior. A service account key acts as a service account (ID prefix `svac_...`), which is a non-human identity. The key continues to work even after the user who created it is removed from the organization. It does stop working if its service account is archived. Personal keys are different: they stop working when their user is removed. If you manage service accounts through the Admin API, those endpoints accept only an access token with the `org:admin` scope, sent in the `authorization: Bearer` header, so a Console Admin API key won't work for them.